A publisher runs copy-editing agents in two environments of self-hosted Claude Managed Agents on Kubernetes. Before putting a restored database in place, the operator needs every sandbox gone, and she isn't sure what to shut down first.

The dispatcher, which manages sandboxes, goes first. Scale it to zero, wait for its running pods to disappear, and then delete the sandbox pods:

```bash
kubectl -n cma scale deployment cma-dispatcher --replicas=0
kubectl -n cma wait --for=delete pod -l anthropic.com/role=dispatcher \
  --field-selector=status.phase=Running --timeout=2m
kubectl -n cma delete pod -l anthropic.com/role=sandbox
```

These commands cover one environment. Run them once per environment, putting that environment's namespace after `-n` where the example has `cma`. With two environments, she runs the set twice.

This comes before stopping the servers and renaming the databases. Swapping without stopping everything can cost sessions created since the backup their files before they are copied.